**I've got the slides for the AI Fluency pK-12 trainer course. Is that everything, or am I missing materials?**

You have one piece of three. The complete AI Fluency for pK-12 Train the Trainer kit on Claude Academy is made up of the deck, the facilitator guide and the learner workbook. Since you already have the deck, the two still to collect are the facilitator guide, which like the deck is for you as the trainer, and the learner workbook, which goes to the people you train. With all three in hand you have the full kit.